Learning draft preferences is a Claude for Outlook (Claude for M365) behavior that is off unless Anthropic turns it on. While it is on, the add-in does three things. It saves the user's edits to drafts on the device, sends those edits to the deployment's model endpoint to build the draft preferences, and adds a summary of the draft preferences to the Instructions field in Settings.